The credential check of a self-hosted Claude Managed Agents server asks the Claude API whether the server's credential for model calls is valid. It applies when the Claude API is the inference provider, the service answering model calls. One check happens at startup, and more follow at 60-second intervals unless `health.check_interval` is changed. A check performs no inference and omits all three ID headers: `anthropic-managed-agents-session-id`, `anthropic-managed-agents-agent-id`, and `anthropic-managed-agents-environment-id`.